A student teacher drafting a handout for her struggling readers worries that every bit of help she adds gives the answer away. Rule R4 in the English language arts (ELA) reference of Anthropic's `k12-lesson-differentiation` skill draws the line that Claude is told to follow for below-level students: scaffolds support thinking without revealing answers. The rule names four kinds to use, which are sentence supports, graphic organizers, annotation cues and vocabulary supports. It also states two prohibitions: "NEVER answer-revealing hints. NEVER simplified content substitutes." The reference holds that swapping in an easier text or prompt removes grade-level engagement and is not a scaffold. A frame such as "The author uses ______ to show ______." fits the rule because the student still supplies the thinking.